**What to say when the record is gone**

Rosa builds an MCP (Model Context Protocol) server for a garden center's plant orders. In testing, she returns to an old chat and asks Claude to add a fern to an order that the server has already deleted. Claude sends the old ID, and she has to decide how the tool answers.

That ID is a handle, which Claude passes back so the server can find a record. When Claude sends a handle that has expired or matches nothing, the server should reply with an error message that says what to do next.

For Rosa's server, a suitable message reads: "No order matches this order_id. It may have expired. Call start_order to begin a new order." The wording is hers to choose, as long as it gives the next step for both cases, an expired handle and an unknown one.